A Bedrock project and its linked user profile must both be named on every Enterprise Frontier Safeguards (EFS) request that a platform sends through Amazon Bedrock. EFS keeps retained Claude prompts and responses in customer-controlled storage. The project isolates one end customer in the platform's AWS account, and the profile identifies that end customer to Anthropic. If the profile is absent, or is a different profile from the one linked to the project, the request fails with a 400 error. If the project is absent, the request can be served without EFS, and no error is raised.